Some Model Context Protocol (MCP) exchanges cannot practically be made fully stateless. The preferred fallback is to include a reference to the state in every request. Going further, to stateful logic and long-lived streaming connections, should happen only if the use case is critical and nothing simpler can solve it. SEP-2575, "Make MCP Stateless" (created 2025-06-18), names these two rules "Prefer State References" and "Treat Statefulness as a Last Resort".